**Q: Which flags does the starter GitLab job pass to `claude`, and is that MCP server line mandatory?**

The quick-setup job for Claude Code for GitLab CI/CD (beta) includes these script lines:

```yaml
  script:
    - /bin/gitlab-mcp-server || true
    - >
      claude
      -p "Task: ${AI_FLOW_INPUT:-'Review this MR and implement the requested changes'}"
      --permission-mode acceptEdits
      --allowedTools "Bash Read Edit Write mcp__gitlab"
      --debug
```

The prompt given to `-p` uses `AI_FLOW_INPUT`, falling back to "Review this MR and implement the requested changes" when that variable is empty or unset. The permission mode is `acceptEdits`, the allowed tools are `Bash`, `Read`, `Edit`, `Write` and `mcp__gitlab`, and `--debug` is on.

The MCP server line is optional. It starts a GitLab MCP server if your setup provides one, and `|| true` keeps that command from failing the script.